**Q: My Claude Code self-hosted runner doesn't trust the Agent Proxy's certificate. I set `--no-agent-proxy-session-tokens`, but every session still fails a proxy check. What am I missing?**

That flag is the wrong switch for this case. When the runner itself can't reach the self-hosted Agent Proxy or doesn't trust the proxy's listener certificate, first reopen direct access to the Anthropic API. Then set the following on the runner, replacing the flag or the `SELF_HOSTED_RUNNER_NO_AGENT_PROXY_SESSION_TOKENS` variable:

```bash
export SELF_HOSTED_RUNNER_SKIP_AGENT_PROXY_CHECK=1
```

Without `SELF_HOSTED_RUNNER_SKIP_AGENT_PROXY_CHECK`, each session fails the runner's proxy check, which matches what you're seeing. With it, the runner registers directly with Anthropic, and both the runner and its sessions hold tokens that also work without the proxy.